**Free repeat queries and fresh data in Snowflake**

Running an identical query again under the same role costs nothing in warehouse time, because Snowflake serves it from the result cache. When fresh data is required, a Snowflake SQL API v2 request can switch that off. The snowflake-api skill in Anthropic's claude-tag-plugins repository names the switch as the session parameter `USE_CACHED_RESULT`, which starts at `"true"` and is passed as a string:

```json
{
  "statement": "SELECT ...",
  "parameters": { "USE_CACHED_RESULT": "false" }
}
```